Lena's logistics server crashes while looking for a text reply that is not there. The crash began after she offered the client's model a weather lookup.

Her server uses Model Context Protocol sampling with tools, which requires a client that declared `sampling.tools`. When the LLM wants to call tools, the client's result has `role: "assistant"`, a `content` array of `tool_use` blocks, the `model` name and `stopReason: "toolUse"`:

```json
{
  "role": "assistant",
  "content": [
    {"type": "tool_use", "id": "call_abc123", "name": "get_weather", "input": {"city": "Paris"}}
  ],
  "model": "claude-3-sonnet-20240307",
  "stopReason": "toolUse"
}
```

Every block carries `type`, `id`, `name` and `input`. Lena's code should read `name` to pick the tool, pass it `input`, and keep `id` for the result. Protocol version `2026-07-28` deprecates sampling, so existing servers SHOULD migrate to LLM provider APIs directly and new ones SHOULD NOT adopt it.